**Operating performance and valuation in Chronograph GP: three components compared**

Three analytical components of the Chronograph GP plugin for Claude examine a fund's portfolio companies, and they differ in the question they answer and in the Chronograph data they read. One uses company metrics, and two use investment metrics.

*Company metrics: `chronograph-budget-vs-actuals-variance`.* This component concerns operations. It sets each portfolio company's operating actuals against budget or plan, computes the variances, flags companies that are off plan and rolls the results up to the fund. The agent of this name makes the comparison through the Scenario field in Chronograph company metrics.

*Investment metrics: `chronograph-markup-markdown-brief`.* Valuation changes within a period are the subject here. The component identifies which portfolio companies were marked up or down, quantifies each change and surfaces the stated basis for it. The changes are then ranked by their impact on fund NAV (net asset value).

*Investment metrics: `chronograph-tvpi-attribution-by-company`.* This component starts from the fund's total value, or TVPI (total value to paid-in capital), and decomposes it into per-company contributions. Those contributions are split into realized and unrealized parts, and the top contributors and detractors are ranked.

The three also single out companies differently. The budget-vs-actuals component flags off-plan companies, the markup/markdown brief orders valuation changes by NAV impact, and the TVPI attribution ranks companies by whether they are among the top contributors to or detractors from total value.